**2000, 1000 and 100 in the Notion API**

Two thousand characters is the most that Notion allows in one `text.content` value or in one `text.link.url`. Equations get half of that, with 1000 characters as the ceiling for an `equation.expression`. The count of items is bounded too: no more than 100 fit in a single `rich_text` array. These numbers are the limits on rich-text objects recorded in the notion plugin's notion-api reference in anthropics/claude-tag-plugins.